**Why leaders trained on Claude first**

"You can't ask an organization to transform if its leaders haven't done the work themselves" was CEO Dave Peacock's explanation for starting AI training at the top. More than 150 senior executives and leaders, including Peacock, were trained on Claude. Executives on the leadership team went first, followed by a three-hour session for the senior leaders one layer down. The company that ordered its training this way is Advantage Solutions, a North American retail services provider.